**Q: A colleague told me Claude's protection against injected instructions is entirely an external filter and the model itself isn't trained for it. True?**

That's mistaken. In its May 2026 article "Best practices for computer and browser use with Claude", which covers the Claude 4.6 family and Claude Opus 4.7, Anthropic says it uses reinforcement learning to build resistance to prompt injection (malicious instructions planted in content an agent encounters) directly into Claude. During training, Claude is exposed to injected content embedded in simulated web pages and application UIs. It is rewarded when it correctly identifies malicious instructions and refuses to follow them. Anthropic calls this layer training-time robustness and says it makes the model itself the first line of defense. Real-time classifiers exist too, as a separate layer.